**We renamed a repo a while ago. Can I still add it to a Claude Tag Bundle under the old name?**

No. When an added entry is a repository's former name, the Claude Tag API (in beta, and limited to Claude Enterprise organizations) rejects the request with status `400` and error code `repository_renamed`. The message reads:

```text
an entry is a repository's former name; `details.current_names` gives the entry to send
```

You don't have to look the new name up yourself. Read it from `error.details.current_names` in the response, put it in place of the old entry, and send the list again. An entry is treated as added if it isn't in the same list when you read the Bundle's current state.